A backend engineer who uses the Anthropic SDK for Rust once sent a request that the Claude API rejected. He drafts a patch so that the library catches the mistake first, fills in a value he forgot, and returns an error whenever a reply holds something unfamiliar. All three ideas would be reported as Important under REVIEW.md, the review instructions in Anthropic's anthropic-sdk-rust repository.

The early check is a client-side copy of validation that the API does, which the file flags. The filled-in value falls under its rule against code that validates, reorders, defaults or drops part of a request the caller built. The error on unfamiliar content matches a third item: code that fails on an enum member, union variant or field that this version of the SDK does not know.